# Comparing the three `jwks` shapes in `anthropic_federation_issuers`

The `anthropic_federation_issuers` data source in the Anthropic Terraform provider (public beta) shows, for each federation issuer, how signing keys are obtained for signature verification. That information sits in the `jwks` attribute. JWKS stands for JSON Web Key Set, a collection of JSON Web Keys (JWKs). Three read-only attributes are nested under `jwks`.

| Nested attribute | Its own field | Meaning of that field | Has `ca_cert_pem` |
|---|---|---|---|
| `discovery` | `discovery_base` | Set when the discovery URL differs from `issuer_url` | Yes |
| `explicit_url` | `url` | The JWKS endpoint | Yes |
| `inline` | `keys` (String) | Inline JWK objects | No |

**Custom certificate authority.** In both `discovery` and `explicit_url`, `ca_cert_pem` is an optional custom CA in PEM format, used for TLS verification of the JWKS fetch. The `inline` shape has `keys` as its only attribute.

**Discovery base.** The `issuer_url` that `discovery_base` is compared with is the issuer's `iss` claim value.

**Polling.** The shapes also differ in what `poll_status` tends to show. That attribute gives the live state of Anthropic's JWKS polling for the issuer. It is populated on single-issuer retrieval and on list responses, and archived issuers are included. For inline-key issuers it is typically null, because they have no polling. A null value does not prove that an issuer uses inline keys, though: `poll_status` is also typically null when the status is temporarily unavailable or when polling has not started yet. To tell these cases apart, look at `jwks` alongside `poll_status`.